A platform engineer reruns last month's tests on the very same model and gets a different number. His director asks which figure belongs in the quarterly report.

The eval-audit-and-sweep skill, published with Anthropic's "Picking the Right Model" workshop materials, has an audit checklist item on staying reproducible over time. It asks for three things. Dependency versions should be pinned. The task set should be versioned, so that a statement like "v3 scored X" is a stable claim. The environment should be containerised or otherwise specified.

The checklist explains why: unpinned dependencies mean that today's number and next month's number are not comparable, even on the same model. If this engineer's dependencies were unpinned, the two figures cannot be set side by side as evidence that anything about the model changed.